A game studio's tools engineer has a detailed specification for an asset pipeline. Building systems like this has meant days of attempts and corrections, and she chops agent work into short sessions for fear that early instructions will be forgotten.

Two improvements in Claude Fable 5 over Claude Opus 4.8 apply. The first is long-horizon autonomy: Claude Fable 5 sustains productive output over extended periods and completes multiday, goal-directed runs with strong instruction retention across long, complex tasks. The second is first-shot correctness on complex, well-specified problems; early testers reported single-pass implementations of systems that previously took days of iteration. She can give Claude Fable 5 the full specification and the goal as one long run. Because autonomous runs can extend for hours, her harness should consider checking on progress asynchronously instead of blocking.